Setting up monitoring checks, creating them, testing them and managing them can all be done using the Checkly CLI (command-line interface), and a skill on the Claude marketplace is dedicated to that work. That skill is `checkly`, which comes as part of the plugin named Checkly alongside a second skill, `playwright-best-practices-for-agents`.